A robotics lab's developer groups approval decisions by conversation. He noticed that the conversation identifiers look like UUIDs, so he validates them as UUIDs and treats a known one as proof that a coding session was already approved.

Both habits are mistakes with Inference hooks, the Claude Enterprise-only feature that sends prompt frames to your AI security server for a verdict. The field is `session_id`, an opaque conversation identifier. It must not be parsed, even when a value such as `22222222-2222-2222-2222-222222222222` looks structured. It is supplied when one exists, so it can be null.

For Claude Code, the value is a best-effort session identifier asserted by the client, which makes it a poor basis for trust. He can store it as a plain nullable string to group log entries, and rest each decision on the transcript in `messages` instead.